Engineers at Dana's logistics startup keep receiving escalated complaints that do not say which part of the product is broken. Dana, the developer who maintains their email assistant, wants to declare which details are mandatory and which are merely nice to have.

In the email-agent demo from `anthropics/claude-agent-sdk-demos`, a one-click action is defined by a TypeScript template whose `parameterSchema` is a JSON schema describing its inputs. The `forward_bugs_to_engineering` example in the Actions Specification (v2) uses `type: "object"` with four properties:

- `emailId` (string): the bug report email to forward
- `priority` (string): the bug priority level
- `affectedFeature` (string): the feature or component affected
- `reproducible` (boolean): whether the bug is reproducible

Three of them are mandatory:

```typescript
required: ["emailId", "priority", "affectedFeature"]
```

Because `reproducible` is absent from that list, it is optional. Dana's missing detail, `affectedFeature`, is already declared as required.